Median task latency fell from 6.2 seconds to 5.3 seconds with one change and to 5.5 seconds with another, while the slow tail (p90) and accuracy showed no significant movement. These results came from a Claude Cookbook eval published in November 2026, run on Opus 5.5 at medium effort through the Claude API. The 13% improvement removed about one call per task (3.5 down to 2.4) by placing first lookups in the opening user turn, the prefetch lever. The 10% improvement saved fewer calls (3.5 down to 3.3) by doubling each lookup's results, the bigger pages lever. Timings vary between runs.